**Q: In the MongoDB Atlas fraud-review cookbook, does the AP2 code have its own private helpers for building decision and audit documents?**

The helpers are shared. In the `mongodb_on_cma` package of Anthropic's claude-cookbooks repository, `tools.py` holds the decision/audit document shapers, meaning the code that gives those documents their form. Two callers use them. One is the `record_decision` handler in the "Fraud Review Agent with MongoDB Atlas and Claude Managed Agents" notebook. The other is the AP2 (Agent Payments Protocol) module, `ap2_mandates.py`. The shapers sit in `tools.py` alongside the MongoDB Atlas setup code that seeds the collection and creates the indexes.